**The `auth` object in the example List Credentials response**

`auth` is an object nested in the vault credential that Anthropic's example response shows for List Credentials, the beta Claude API endpoint `GET /v1/vaults/{vault_id}/credentials`. In that example it contains two entries. Its `type` is `"static_bearer"`, and its `mcp_server_url` holds the address of an MCP (Model Context Protocol) server, `https://example-server.modelcontextprotocol.io/sse`.

```json
"auth": {
  "mcp_server_url": "https://example-server.modelcontextprotocol.io/sse",
  "type": "static_bearer"
}
```